An IT administrator at an architecture firm wants to automate one more chore. When a colleague asks for a connector, he would like his script to switch it on without anyone clicking through a screen. His attempt fails with HTTP status 400.

The Claude API's beta Organization API returned `legal_attestation_required`. The organization must accept legal terms each time it enables a connector, and only a signed-in owner can do that. For this reason the connector cannot be enabled through this API.

The step has to happen in claude.ai. He asks one of the firm's owners to sign in there and enable the connector, and an owner who does so approves the Connector Request. Since the terms must be accepted on every enablement, an earlier acceptance won't cover the next one, and he will need an owner again then.